At a bank's IT help desk, Aliyu Hosseini gets two tickets about Claude Code in one morning. The first developer hit a connection failure behind the corporate proxy. The second couldn't create a cloud session at all. Aliyu wants error messages that tell him what to do.

Claude Code 2.1.273 improved both messages. In-session SSL certificate and proxy connection errors now name the error code and what to fix; for an untrusted corporate CA (certificate authority), for example, they point to `NODE_EXTRA_CA_CERTS`. When a cloud session can't be created because the user's Claude login expired or was revoked, the error tells the user to run `/login`. If that second message appears, the developer's fix is one command:

```
/login
```